Which guide should be handed to Claude when Claude is the one that has to read about the API? Anthropic provides a concise API guide written for exactly that reader and meant for ingestion by Claude. It can be found on Claude Platform at https://platform.claude.com/docs/en/claude_api_primer, and its title is "API primer for Claude ingestion".